**I'm fairly new to Claude Code. I have a subagent with a name working in the background of my session, and I just want a quick look at how it's doing. What's the shortcut?**

Type `@` followed by the first letter of the subagent's name, and Claude Code shows its status. For a subagent named "reviewer", for example, you would type:

```
@r
```

A subagent is a delegated worker inside a session that does a side task in its own context and returns a summary. This shortcut applies to a named subagent running in the background of the session you're currently in. If you want a list of everything running in that session's background, use `/tasks`.